**Is there any way to run my LinkedIn advertising from inside Claude? I keep switching tabs all day and wondered if something exists for that.**

Yes. The Claude marketplace lists a plugin called LinkedIn Ads by Markifact, and its stated purpose is to let you "create, manage and report on LinkedIn Ads in Claude." That covers three kinds of work: setting ads up, adjusting them afterwards, and reporting on them. The listing credits this work to Markifact's LinkedIn Ads MCP, the component behind the plugin. It also states one condition that applies throughout, which is that every change waits for your approval before it goes through.